**Text-completion scripts that break on the new major version**

An old Python script that talks to Claude through text completions stops working under `anthropic` 1.x. The path forward is a port to the Messages API. Whoever performs the port should surface the model choice to the project owner instead of settling it silently. The calls affected are those to `completions.create`, along with prompts assembled from `HUMAN_PROMPT` and `AI_PROMPT`.